Five pitfalls are marked critical for anyone building on the Zoom Video SDK under Linux: video must go through raw data because no Canvas API exists, audio depends on PulseAudio, the Qt5 libraries have to be the ones shipped with the SDK, raw data memory must be set to heap mode, and headless machines need a virtual speaker and mic. This list of "Critical Gotchas" comes from the `video-sdk/linux` skill of the partner-built Zoom plugin, found in the anthropics/knowledge-work-plugins repository on GitHub.